Which areas of a Claude Sonnet 5.5 integration need review before an upgrade? Three concern thinking and history: thinking can no longer be turned off, thinking blocks may open a response, and edits to earlier turns fail by default. Two concern schemas: rare mismatches get a new stop reason, and most nonstandard keywords are rejected. Three concern tools: computer use needs the toolset, the beta advisor tool allows fewer advisors, and certain MCP server names are refused. The last is that extended batch output is unavailable. Together these are the nine breaking changes in Claude Sonnet 5.6.